The prerequisites for the Bundles endpoints of the Claude Tag API (beta, Claude Enterprise organizations only) come in three parts. First are the general Claude Tag API prerequisites. Second is an Enterprise Admin API key in `ANTHROPIC_API_KEY`, holding `read:claude_tag` for reading and `write:claude_tag` for making changes. Third is a Slack channel or workspace that is already set up, since only those have an ID in the API. A Bundle is a named set of access for Claude in Slack, and attaching one never performs that setup for a channel.